Schema order controls output order in structured outputs on Claude Mythos Preview and models numbered 5.5 or lower. Claude writes properties in the sequence listed, required or optional alike. It may pass over an optional one and cannot return to it once a later property is written.

```json
{
  "type": "object",
  "properties": {
    "notes": { "type": "string" },
    "name": { "type": "string" },
    "email": { "type": "string" },
    "age": { "type": "integer" }
  },
  "required": ["name", "email"],
  "additionalProperties": false
}
```

Here, starting with `name` rules out `notes`, even if the input supplies a value for it. The request succeeds anyway.